The Claude marketplace listing for Windsor.ai for Web Analytics states which services the plugin works with. Its description names seven of them: GA4 (Google Analytics 4), Search Console, Google Business Profile, Microsoft Clarity, Bing Webmaster Tools, Yandex Metrica and PageSpeed. The plugin lets users ask Claude about website and organic search traffic through Windsor.ai.